**When account plugins are missing from Claude Code**

If plugins installed in Claude, or distributed by an organization, are absent from Claude Code, a few conditions are worth checking. The version must be v2.1.273 or later. The sign-in must use a Claude account, because an API key sign-in or a cloud provider such as Amazon Bedrock receives no synced plugins. A sign-in made on an older version can delay the start by a few hours, and running `/login` again starts it immediately. The mechanism at work is plugin sync, which runs a single time at each Claude Code startup.